**Q: If we use Claude through Microsoft Foundry for Claude Desktop, Microsoft runs the model and Anthropic is out of the picture, right?**

No. Microsoft Foundry offers Claude models in two hosting options, Hosted on Azure and Hosted on Anthropic, and Anthropic operates the Claude models under both. In each case Anthropic handles conversation data as an independent processor for Microsoft, and your use of Claude through Microsoft Foundry is subject to Anthropic's data use terms.

You pick the hosting option when you configure the model deployment in Microsoft Foundry. For Claude Desktop on 3P (third-party) with Microsoft Foundry, that means the choice is made on the Foundry deployment that the app uses for its Claude models.